Running a batch of Claude's tool calls in order and halting on the first failure is normally just one option. A developer on the Claude API could instead run the calls concurrently or mix both approaches. That freedom disappears for two tools, where sequential, stop-on-failure handling of a multi-call turn is required: the computer use tool and the browser use tool.